To tell which settings level supplied a Claude Tag value, the beta Claude Tag API reports an origin for it. Among the possible origin types are `BetaClaudeTagSlackChannelSettingSource`, `BetaClaudeTagSlackWorkspaceSettingSource` and `BetaClaudeTagSlackParentChannelSettingSource`, and three further types exist beside them. The list is not closed, as new types can be added. The union of these types is called `BetaClaudeTagSettingSource`.